**Help desk log: four Claude Console workspace tickets**

Workspaces split a Claude Platform organization into projects, environments or teams. These invented tickets show typical requests and how each was resolved.

**Ticket 1: "I can't find how to change which workspace I'm viewing."**
Resolution: the workspace picker is in the sidebar of pages that belong to a workspace. We sent the requester to Files (`platform.claude.com/files`) and had them choose the workspace there.

**Ticket 2: "Please give Tomás developer access to Analytics."**
Resolution: an admin opened the Members page (`platform.claude.com/settings/members`) and clicked **Add to workspace**. They picked Analytics as the workspace, Tomás as the organization member and Workspace Developer as the workspace role, then confirmed with a second click on **Add to workspace**.

**Ticket 3: "Take Lena and Arjun off Analytics, but keep them in the company account."**
Resolution: on the Members page, the admin first set the **Workspace** dropdown to Analytics. That step matters, because **Remove member** removes the person from the organization itself while the dropdown reads **All**. For Lena, the admin opened the three-dot **More actions** menu at the end of her row, chose **Remove member** and clicked **Remove**. Arjun stayed: he holds the organization billing role, and billing members, like organization admins, can't be taken out of workspaces for as long as they keep that organization role.

**Ticket 4: "I set a spend limit for Analytics but see no rate limit field next to it."**
Resolution: working as designed. A workspace's spend limits and its rate limits are configured on different Console pages, so the rate limit is a separate visit.